Lin coordinates a documentation team whose pull requests often carry long discussions and attached files. She wants an automated review that follows her own written instructions, yet also takes in what people have already said and uploaded. She fears she must choose one or the other.

The `track_progress` input of Claude Code Action v1.0 covers both. According to the migration guide, it preserves GitHub context by automatically including all PR or issue details, comments and attachments. It also works with custom prompts: the text in the `prompt` input is injected as custom instructions while the context is maintained. Lin keeps her `prompt` and adds one line to the step's `with:` block:

```yaml
track_progress: true
```

The same setting creates tracking comments with progress indicators. It works only with a fixed list of pull request and issue events, and using it with any other event causes an error.